**Four misconceptions about tool input in the Claude API**

**"Every tool schema has to be typed out as JSON."** The Tool Runner, a beta feature of the Claude SDKs, builds schemas automatically. It derives them from `BaseTool` subclasses in Ruby, `jsonschema` struct tags in Go, annotated classes in Java, Zod schemas in TypeScript and function signatures in Python. PHP's `BetaRunnableTool` still takes a hand-written schema.

**"Streaming a request means tool input shows up as it is generated."** By default it does not. The API buffers and validates each tool-input parameter before the first `input_json_delta` event for that parameter goes out. A short argument like `{"location": "Paris"}` hides the effect. A code block, document or file body exposes it, since nothing arrives until the parameter is complete; at 20K tokens the silence lasts multiple minutes. Setting `eager_input_streaming: true` on a user-defined tool turns the buffering off for that tool.

**"Eager input streaming introduces new event types."** The events are unchanged. A tool call still opens with `content_block_start`, continues through N `input_json_delta` events and ends with `content_block_stop`. What differs is when the deltas arrive and whether the API has validated their content. Without buffering it has not, so the client must be ready for invalid JSON.

**"The flag always yields early, unchecked fragments."** On Claude Opus 5.6 and Claude Sonnet 5.6, a tool that sets `strict: true` together with `eager_input_streaming: true` continues to be checked. Its input can also arrive all at once at the end, so a client for those models should not count on incremental fragments from such a tool.